**Silence when no community skill fits well**

A loosely related suggestion is noise, and showing nothing is preferable to annoying the user. On that reasoning, one skill in Anthropic's claude-for-legal repository instructs Claude to mention a community skill only where it matches the user's task strongly. If nothing clears the bar, Claude is to produce no output, which includes leaving out any report that the search came up empty. The rule comes from related-skills-surfacer in the legal-builder-hub plugin.